Lemma granularity, in the Presentation Pass Prompt of Anthropic's math-olympiad skill, is the rule for deciding whether a lemma in a verified proof stands alone or is folded into the main argument. A lemma is inlined if it is used once and its proof is at most 3 lines. It stays standalone if it is used twice, or if its statement alone clarifies the structure, even with a 1-line proof. Standalone lemmas are named descriptively: "Combinatorial dimension bound", not "Lemma 2".